**Q: Didn't it take Base44 a couple of years to get any real share of the AI app builder market?**

No, the reported timeline is far shorter. According to Anthropic's Base44 case study, the platform captured more than 10% of the AI-powered app builder market within four months, from June to October 2025. Base44 lets people who don't write code describe an application in natural language and receive a functional version with backend, database, user logins and analytics. The case study describes Claude as the platform's "creative center" during this growth, maintaining consistent quality at scale. The 10% figure is the case study's claim and applies to that 2025 window.